**Q: The human approval tutorial for Managed Agents does its gating through custom tools, right?**

Right. CMA_gate_human_in_the_loop, one of the guided tutorials for Claude Managed Agents (CMA), builds human-in-the-loop expense approval on two custom tools, `decide()` and `escalate()`. It also teaches what the launch-your-agent example bank calls the `requires_action` idle bounce. That bank, collected on 2026-06-14, lists the tutorial among those that each cover one primitive end to end. The notebook belongs to the official cookbooks in the `managed_agents/` folder of anthropics/claude-cookbooks.